**A red build after switching models**

Your preserved thinking test passed until a session changed Claude models midway, and now it fails with no edit to the history. The likely fault is an assertion that `input_transformations` (Claude API, beta header `thinking-binding-controls-2026-08-01`) must be empty. Entries carrying `model_binding_mismatch` or `organization_binding_mismatch` are normal at that point and shouldn't fail the build. Only one reason shows that content before a thinking block was altered, and the test should key on it alone: `prefix_binding_mismatch`.